# Questions about gateway sign-in in Claude Desktop on 3P

**Which key chooses how users sign in to the gateway's identity provider (IdP)?**
`inferenceGatewayOidcAuthFlow`, available since version 1.25927.0. It accepts `browser`, the default, which uses the system browser, or `broker`, which uses the OS Microsoft Entra broker.

**Is the key current?**
It is deprecated. Switch to `inferenceIdpAuthFlow` together with `inferenceIdpOidc` after every desktop in the fleet runs a release that reads them. The original key keeps working, and no end date has been set.

**What does `browser` need at the IdP?**
Register `http://127.0.0.1:<port>/callback` as the redirect URI. For Microsoft Entra, register `http://127.0.0.1/callback`.

**What does `broker` offer and require?**
It can satisfy Conditional Access device and token-protection policies. It relies on Web Account Manager on Windows or Company Portal on macOS and does not work on Linux. The IdP must be Microsoft Entra ID, the redirect URIs for the Entra ID application registration must be added, and the issuer must take this form:

```json
{
  "inferenceGatewayOidcAuthFlow": "broker",
  "inferenceGatewayOidc": {
    "clientId": "YOUR_CLIENT_ID",
    "issuer": "https://login.microsoftonline.com/{tenant-id}/v2.0"
  }
}
```

**Sign-in is configured, but the gateway URL from our bootstrap server was dropped. Why?**
`inferenceGatewayBaseUrl` is origin-pinned. Claude Desktop drops a bootstrap-delivered URL whose origin differs from that of `bootstrapUrl`. The limit is lifted when `bootstrapOidc` is set, and values from an MDM profile, the local configuration file or the Enterprise Admin Console are exempt.